Viktor, a network administrator, has locked down outbound traffic from his company's Claude Code machines. A few of them must sign up with Anthropic on their own, and he needs to know what to open for those.

These are Claude Code self-hosted runners that register directly, so their registration and their own calls to Anthropic skip the self-hosted Agent Proxy. Under the runner egress rule, which restricts outbound traffic from runners, Viktor also allows the Anthropic API's inbound addresses on port 443 and adds a hosts entry for `api.anthropic.com`. In Kubernetes, he applies the `claude-runner-direct-api` policy and gives those runners its `direct-api` label.

The opening has a cost: while direct access is open, sessions can reach the Anthropic API without the proxy. He should give it only to runners that need direct registration.